A coworking-space operator is about to let an assistant use tools that cancel desk bookings and issue refunds. The tools live on an internal Model Context Protocol (MCP) server, and the Go developer assumes each call will ask first, because that is what she remembers MCP tools doing.

That memory applies to the MCP toolset in Claude Managed Agents (beta), whose default permission policy is `always_ask`. Her design is different: a self-hosted sandbox worker wraps the server's tools as custom tools, and custom tools default to `always_allow`. A declaration that copies only the name, description and schema inherits that default.

She should therefore add a policy to each wrapped tool. The field is `PermissionPolicy` in Go and C#, `permissionPolicy` in Java and PHP, and `permission_policy` otherwise, as in Python.